The portfolio-rebalance-review skill in Anthropic's Claude for Financial Advisors plugin bars stand-in holdings. No portfolio is saved to the connected analytics platform on positions the advisor didn't supply. When a position wouldn't resolve, any proxy (a substitute holding standing in for it) is never Claude's own pick. The skill states the edge case directly: "being asked to choose one is not the advisor naming it".